A stop request in self-hosted Claude Managed Agents (beta) comes in a default mode and a forced mode. By default the work item enters `stopping`. The worker sees this at its next lease heartbeat, cancels the session's in-flight tool calls and confirms, and the item then reads `stopped`. With `force: true`, the item reads `stopped` right away. Tool calls in flight end no earlier under force, since the worker's next heartbeat is still when it detects the stop.